Investment Thesis & Risks covers pages 3-5 in the chart list of the report template for Anthropic's initiating-coverage skill, from the anthropics/financial-services repository. Three charts are listed for these pages. One shows TAM (total addressable market) growth and opportunity as a stacked area chart. Another is a competitive positioning matrix in 2×2 form with bubbles. The last traces the margin expansion pathway as either a waterfall or a line chart.